`uv` is the alternative installer for tau2-bench in the setup guide for Anthropic's Picking the Right Model workshop. `uv sync` takes the place of creating a venv and running `pip install -e .`, and everything downstream then stays in `uv`:

```bash
uv sync
uv add <package>
uv run tau2 ...
uv run python ...
uv run python -c "import X"
```

`uv add` handles dependencies, which persist in the lockfile and survive `uv sync`. `uv run` replaces bare `python` or `tau2` for execution. The last command verifies that a dependency is reachable from the entrypoint that will actually be used.